**`recording-change` (Zoom Video SDK for Web)**

`recording-change` reports changes in cloud recording state in the Zoom Video SDK for Web. The state is read from `payload.state` and takes values such as 'Recording', 'Paused' and 'Stopped'. The example in the Zoom plugin's event-handling guide shows a recording indicator only when the state is 'Recording'. For every other state it hides the indicator:

```javascript
client.on('recording-change', (payload) => {
  const { state } = payload;
  // state: 'Recording', 'Paused', 'Stopped', etc.
  
  if (state === 'Recording') {
    showRecordingIndicator();
  } else {
    hideRecordingIndicator();
  }
});
```